**Q: Our marketing team lives in Adobe apps. If we start something in Claude Design, what's the path back into Adobe?**

Adobe describes two paths in its statement on Anthropic's Claude Design product page. The first is for anyone: start a concept in Claude, then use the Adobe for creativity connector to take social posts, presentations, flyers and more "from draft to done in Adobe Express."

The second is aimed at marketers. According to Adobe, they can turn an idea from Claude Design into a personalized, on-brand website or email campaign that is ready to deliver to customers, using Adobe Experience Manager and Adobe Journey Optimizer. Adobe says this takes "just a few clicks."